**Very large tool catalogs in one conversation**

An application that exposes thousands of tools through the Claude Messages API has a ceiling of 10,000 in two categories: deferred tools (those with `defer_loading: true`) and tools defined after the first user message, as the `inline-tools-2026-09-15` beta allows. What matters is how many are available after any message. Exactly 10,000 is within the limit; one more in either category is not. The request is then rejected with a 400 error, and `error.details.error_code` reads `available_tools_limit_exceeded`.